An analytics engineer points a Claude Agent SDK agent at two MCP (Model Context Protocol) servers: a database server for reports and a remote server hosted elsewhere. From inside the office network, both show `"failed"` in the `init` system message.

Each kind of server has its own likely cause. For a database server, an invalid connection string is a common one. He should verify that the string's format is right, for example `postgresql://user:password@localhost:5432/mydb` for a Postgres database, and that the database itself is accessible from where the agent runs.

For a remote server reached over HTTP or SSE, network issues are a common cause of the `"failed"` status. He should check that the configured URL is reachable and that any firewalls along the way allow the connection. Once both are fixed, the `init` message of the next query shows the new status for each server.